A team that wants Claude Code to reach its own internal tools and services faces two questions. One is how to make the connection, which MCP integrations provide. The other is whether a given need justifies building a custom tool or whether a script is enough. Both questions are covered in the on-demand webinar that Anthropic calls "Claude Code Advanced Patterns: Subagents, MCP, and Scaling to Real Codebases."